**Review notes: a skill that a teammate wants to enable in Claude**

*Situation: a teammate on the Claude Enterprise plan obtained a third-party report-building skill and plans to upload and enable it. A skill gives Claude specialized knowledge and workflows through bundled files.*

**Comment 1: Know what can go wrong.** Skills may include third-party packages and software, or tell Claude to install them to complete a task. Two risks are the most significant. Prompt injection lets Claude be manipulated into executing unintended actions. Data exfiltration can be caused by malicious package code or by prompt-injected data leaks. Anthropic has put several mitigations in place, and skills should still be installed only from trusted sources.

**Comment 2: Read the files first.** A skill from a less-trusted source should be reviewed before it is enabled, and that applies even when a colleague shared it. Go through the bundled files to understand what the skill does, paying particular attention to:

- code dependencies
- bundled resources such as images or scripts
- instructions or code directing Claude to connect to potentially untrusted external network sources

**Comment 3: Expect a scan if the organization has one.** On the Enterprise plan with skill scanning turned on, each third-party skill you upload or edit is checked for malicious content before it can run. Most scans finish in about one to two minutes. An edit triggers the check just as an upload does.

**Comment 4: If the scan blocks it.** A blocked skill can't be used until you fix what was flagged and upload it again.